**Worked example: adding and removing tools for a single Managed Agents session**

Consider an agent in Claude Managed Agents (beta) whose configuration includes one skill, one MCP server, and a `tools` list that contains the `read` tool along with an `mcp_toolset` entry referring to that server. Each case below creates a session with an `agent_with_overrides` object, the form of the `agent` parameter that changes settings for one session only.

**Case 1: grant one extra tool.** The developer sends a `tools` override that lists only the new tool, expecting it to be appended. Overrides don't append. The list that is sent becomes the whole list, so the correct request names the existing tools and the new one together. A one-off grant like this is a typical use of overrides, because it avoids versioning the agent.

**Case 2: run with no tools.** Sending an empty array for `tools` while `skills` is omitted yields a 400 error. The omitted `skills` field is inherited, so the session still has a skill, and skills require `read`. That restriction applies only while the session's effective `skills` is non-empty, and `skills` itself can be cleared with `null` or an empty array.

**Case 3: run without the MCP server.** Clearing `mcp_servers` alone also yields a 400 error, since the inherited `tools` still contains the `mcp_toolset` that points at the server. The working request does two things at once: it overrides `tools` with a list that keeps `read` and drops the `mcp_toolset`, and it clears `mcp_servers`.

After any of these sessions starts, the agent still has its skill, its server and its original tool list, and a session created later from the plain agent ID receives them all.